**How to run the privacy-legal policy monitor**

This procedure applies to the policy-monitor skill in the privacy-legal plugin of Anthropic's claude-for-legal GitHub repository.

**1. Choose the mode.**

```
/privacy-legal:policy-monitor
/privacy-legal:policy-monitor "We want to start using behavioral data to personalize onboarding emails"
```

The first command has no argument and starts sweep mode, as does `--sweep` or a scheduled trigger. A sweep compares all outputs since the last sweep with the current policy. The second command describes a proposed new practice, so it starts direct query mode, which compares that practice with the policy and suggests updates. Scheduled execution requires a scheduled-tasks integration that is not bundled with the plugin.

**2. Expect the scope to be set by date.** The sweep reads **Last policy sweep** under `## Outputs` and scans files in the outputs folder dated after it. With no recorded date it scans everything and notes: "First sweep — scanning all outputs." An empty folder, or one with no new files, produces a message that there are no new outputs since the last sweep date.

**3. Review the Privacy Impact Assessment (PIA) findings.** The sweep pulls out data categories processed, purposes, third parties and subprocessors, retention periods, user rights implications and any conditions placed on the processing. Whatever is missing from the current policy commitments is flagged.

**4. Review the triage findings.** For triage results with a PIA REQUIRED or PROCEED outcome, the sweep extracts what was approved and any conditions implying a public commitment, such as "disclosure to affected parties required before launch". It flags approved practices that the policy doesn't cover and conditions that need policy language.

**5. Check the date.** After the sweep completes, **Last policy sweep** in `~/.claude/plugins/config/claude-for-legal/privacy-legal/CLAUDE.md` is updated to today's date.